**The `reference/` folder of a multi-domain Agent Skill**

The `reference/` folder in Anthropic's `bigquery-skill/` example holds one file per subject area: `finance.md` for revenue and billing metrics, `sales.md` for opportunities and pipeline, `product.md` for API usage and features, and `marketing.md` for campaigns and attribution. Splitting content by domain like this is the right choice when a single Agent Skill covers several areas. Claude opens just the file for the domain in question, which holds token usage down and keeps the context focused on the request.